**Q: I positioned a `Box` in my Claude Code mod with `position`, `top` and `left`. In VS Code it's as if I never set them. Do I have the syntax wrong?**

Probably not. The Claude Code VS Code extension ignores some element props and draws the element as if you had left them out. For a `Box` in the tree your `ui.render` hook returns, the ignored props are:

- `position`, along with its `top`, `left`, `right` and `bottom`
- `alignSelf`
- `borderDimColor`
- `hover`

Your `Box` is therefore drawn in VS Code the way an unpositioned one would be. If the mod targets VS Code users, check that the layout still reads correctly without positioning, self-alignment, a dimmed border or hover behavior. Other elements, including `Text`, `Button` and `Code`, have their own lists of props the extension ignores.